CoCounsel Legal (Thomson Reuters) is a connector that can be added to Claude Cowork for regulatory analysis. With it, Claude grounds an applicability brief in authoritative content and includes citations that the user can verify. An applicability brief is the document that sets out what changed in a regulation, which provisions apply to a company, and what to do by when.